Natural Korean and strict prompt-following were the two reasons one Asian consumer AI company gave for selecting Claude. On language, co-founder Djay Lee pointed to a more natural Korean tone, better emulation of human language, an understanding of intent and the ability to speak sentimentally. On prompts, the company found Claude stricter in following them than other models, a fit for character-based interactions. These assessments, made without reference to a specific model version, come from WRTN in Anthropic's customer case study.